**Q: I'm not much of a programmer, and I keep putting off automating a few repetitive chores because the hosting part scares me. With the CodeWords plugin for Claude, do I still have to write the code and set up the deployment myself?**

No, going by what CodeWords says in its Claude marketplace listing. The listing says the plugin lets you build, deploy, and run automation workflows and websites directly from conversation. Your part is to describe what you want to automate or build. CodeWords, the listing says, "handles the rest," and it names four jobs: writing the code, connecting your services, deploying to the cloud, and scheduling runs.